**Worked example: cost, burn and runway in `hiring_decision.md`**

This example follows the arithmetic of "Budget Impact Analysis: Hiring 3 Senior Engineers", a sample output report stored at `claude_agent_sdk/chief_of_staff_agent/output_reports/hiring_decision.md` in the anthropics/claude-cookbooks repository. It belongs to the chief of staff agent among the Claude Agent SDK recipes. TechStart Inc and all numbers below are invented sample data.

**Step 1: one-time costs.** Each hire carries a $30,000 recruiting fee, $5,000 of onboarding and $8,000 of equipment and setup. That is $43,000 per engineer and $129,000 for three.

**Step 2: recurring costs.** These are listed separately: $200,000 base salary, benefits and taxes at 30% of salary ($60,000), and $20,000 of equity value. The report puts recurring costs for all three at $780,000 a year, or $65,000 a month.

**Step 3: first-year investment.** One-time costs plus one year of recurring costs gives $129,000 + $780,000 = $909,000.

**Step 4: net burn.** Net burn is monthly gross burn minus monthly revenue. In June 2024 it is $525,000 − $290,000 = $235,000. After hiring it is $590,000 − $290,000 = $300,000.

**Step 5: runway.** Runway is cash in bank divided by monthly net burn, so $10,000,000 / $235,000 gives 42.6 months. For the post-hiring figure, the one-time costs come out of cash first, leaving $9,871,000, and dividing by $300,000 gives 32.9 months.

**Step 6: add growth.** The 32.9 months is the conservative case, which assumes no revenue growth. A second case compounds revenue at 15% month over month and tracks revenue, net burn and cumulative cash each month to locate break-even. Revenue starts at $333,500 in July 2024, and the report names November 2024 as the break-even point.